The team behind a math tutoring service examines one ten-turn session and finds dropped-reasoning reports on eight responses. They open eight tickets, assuming eight bugs.

The tutor runs on Claude Haiku 5.5, which has preserved thinking. The Claude API verifies that the conversation before each replayed `thinking` block matches what produced it. In `drop_block` mode, blocks that fail are dropped and listed in the response's `input_transformations`.

Eight flagged responses can come from one cause. A ten-turn conversation with a single edit at turn 3 shows entries on eight responses, yet it has one break. A failed block fails again whenever a later request replays it. The team should therefore count new dropped blocks per conversation and look at the turn where the conversation first broke, since a per-request tally overstates the damage.